**Adapting a Rust request from a PDF to an image**

Suppose a Rust service already asks Claude about uploaded documents, and a new requirement arrives: some users will send a picture of a chart instead. With the Anthropic Rust SDK and the Claude API's Files API, the shape of the request stays put and one block changes type.

The existing document code looks like this, where `file` is the result of an earlier `client.files().upload(...)`:

```rust
let question = MessageParam::user([
    DocumentBlockParam::from_file_id(&file.id).into(),
    ContentBlockParam::text("Summarize this report."),
]);
let params = MessageCreateParams::new("claude-opus-5-6", [question], 16000);
println!("{}", client.messages().create(params).await?.text());
```

The pattern is a file block and a text block placed together in one user message, which is then sent to `claude-opus-5-6` through the Messages API. The file block identifies the upload, and the text block says what to do with it.

For the chart, the first block is the part to replace. Images have their own block type, so the service refers to the upload with `ImageBlockParam::from_file_id` in place of `DocumentBlockParam::from_file_id`, and rewrites the text block to ask about the chart.

The service therefore needs one branch before it builds the message:

- A PDF or other document takes `DocumentBlockParam::from_file_id`.
- An image takes `ImageBlockParam::from_file_id`.

If the service receives the picture as a request body and never writes it to disk, it can upload straight from memory. `Upload::from_bytes` accepts the bytes and a filename, and `content_type()` is chained onto it in the same way as with `Upload::from_path`.